# Glossary: patent terms and features in Solve Intelligence

These entries draw on Anthropic's case study of Solve Intelligence.

**Solve Intelligence.** This medium-sized North American company in the legal industry uses the Claude Platform. It builds AI for each stage of a patent's life: application drafting, office action responses in prosecution, claim charting in litigation, and portfolio mapping against the competitive landscape.

**103 rejection.** The term means a patent examiner's objection that an invention is obvious. Building a response to one was among the tasks Claude faced in the company's model evaluation, along with locating one claim limitation buried in hundreds of pages of earlier patents.

**Invalidity work.** Here a team must show that a patent's claims aren't new. In Solve Intelligence, Claude interprets the claims, generates search strategies, reviews candidate references, traces citation networks and tests every document against individual claim limitations. Teams schedule the run off-hours or overnight, and the attorney comes back to cited analysis and decides what holds up and what to tell the client.

**Charts.** The company's litigation tool builds claim charts, which map each element of a claim against earlier inventions or products, for invalidity, infringement and freedom-to-operate work. References may be uploaded by attorneys or found by Claude. A first pass returns in minutes, with a clickable citation linking every conclusion to its source, so the attorney verifies the reasoning instead of repeating it.

**Templates, prompt libraries, project instructions and custom skills.** Claude follows these features so that drafts match each attorney's and firm's style. They exist because, as Partnerships Lead Angel Wang explained, two excellent attorneys can choose very differently on claim scope, drafting style, level of detail, or how aggressively to distinguish the prior art.